**Zoom token expired. What's the request to get a new one?**

Send a POST to `https://zoom.us/oauth/token`, passing your Zoom app's client ID and client secret as basic auth and the refresh token in the body. The MCP setup guide in the Zoom plugin, a partner-built Claude plugin in Anthropic's knowledge-work-plugins repository, shows it with curl:

```bash
curl -X POST https://zoom.us/oauth/token \
  -u "CLIENT_ID:CLIENT_SECRET" \
  -d "grant_type=refresh_token&refresh_token=YOUR_REFRESH_TOKEN"
```

The `-u` flag carries the client credentials, and `grant_type=refresh_token` marks the request as a refresh. This exchange gives you a new `access_token` and a replacement `refresh_token`. The guide puts access token expiry at about 1 hour.